**Q: I set Preferred Location to Sidebar in the Claude Code VS Code extension, but I remember New session always opening yet another tab. Is that just how it works?**

That was the earlier behavior. Claude Code 2.1.275 (September 17, 2026) changed it: choosing New session in a Claude editor tab opens the session in the sidebar when Preferred Location is set to Sidebar, instead of always creating another tab.

You may notice a second difference from the same release. A message that you send while Claude is working waits at the bottom of the conversation until Claude starts on it. Both changes were made to the VS Code extension.